**Q: Walk me through it. If I tell Claude for Manufacturing "Pull last month's production together with the ERP," what does data-consolidate do, in order?**

The data-consolidate skill's quick start has seven steps:

1. Read the export folder and identify each file by name and header signature.
2. Report each data source's timestamp and coverage window before joining anything.
3. Pull the ERP (NetSuite or Infor M3) and any live CMMS (maintenance system) connector, scoped to the same window.
4. Normalize keys, logging every rule that fires.
5. Join around the five anchors: part, production work order, sales order, lot and asset.
6. Classify every mismatch and propose each fix, applying nothing without a yes.
7. Emit the dataset and the data quality report.